Observability for AI agents, spanning logs, metrics, dashboards, uptime and incidents, is the stated purpose of one plugin in the Claude plugin marketplace. That plugin comes under the Better Stack name and is called the Better Stack plugin for Claude. Anyone looking for the address attached to it will find mcp.betterstack.com given on its marketplace page.